# Worked example: reading micro1's reported numbers

Anthropic's case study of micro1, a recruiting company whose AI interviewer runs on Claude, gives headline figures for micro1 as a whole and separate figures for two customers. Some simple arithmetic shows how they relate.

**Step 1: list the headline figures.** With Claude, micro1 was reported to conduct over 3,000 AI interviews per day, to reduce recruitment costs by 85% compared to traditional methods, and to achieve 5x higher human interview pass rates.

**Step 2: check the pass rate against Deel.** At Deel, 85% of candidates used AI for take-home tests. micro1's AI interviewer raised Deel's human interview pass rates from 10% to 50%, and 50 ÷ 10 = 5, the same multiple as the headline.

**Step 3: check the staffing figure against Legal Soft.** Legal Soft's interviewing team shrank from 33 people to 12 while it kept up 10,000 candidate screenings a month. The drop is 21 people, and 21 ÷ 33 is about 64%, which agrees with the reported 64% less staff time.

**Step 4: keep similar percentages apart.** The headline 85% is micro1's cost reduction against traditional methods, whereas Deel's 85% is a share of candidates. Deel's own recruitment cost reduction was reported as over 80%, achieved while candidate quality improved. Legal Soft's savings were given in dollars, at over $400,000 annually in recruitment costs, along with a 30% improvement in EBITDA margins (EBITDA is earnings before interest, taxes, depreciation and amortization).